**I've built pipelines like this before and would normally loop over deals one at a time for the detail. Does the S&P Global funding-digest skill work that way?**

It avoids the loop. The funding-digest skill collects every `transaction_id` from the successful funding-round results and enriches them with detailed round information together:

```
get_rounds_of_funding_info_from_transaction_ids(
    transaction_ids=[all_funding_ids]
)
```

The instruction is to pass all the IDs in a single call, or a small number of calls, rather than one call per transaction. The skill's reason is that the tool handles batches efficiently.